**MCP call fails in my plugin command. Retry? How many times?**

Wait and retry, with a maximum of 3 attempts. That is the error handling pattern in the plugin-dev toolkit's tool-usage reference for MCP (Model Context Protocol) tools in Claude Code plugins, and it applies to errors such as rate limits or network problems:

```markdown
Steps:
1. Try to call mcp__plugin_api_server__get_data
2. If error (rate limit, network, etc.):
   - Wait and retry (max 3 attempts)
   - If still failing, inform user
   - Suggest checking configuration
3. On success, process data
```

Should the call keep failing after those attempts, the command tells the user and suggests checking the configuration. When the call succeeds, it goes on to process the data.